**Which wrapper object does Ruby use for a plain JSON schema?**

*I saw `JSONOutputFormat` in PHP code for Claude and went hunting for the Ruby class I have to instantiate. What am I missing?*

You aren't missing anything, because the Claude Ruby SDK needs no helper class here. For structured outputs, which make Claude's reply follow your schema, `client.messages.create` takes `output_config:` as nested hashes, next to `model:`, `max_tokens:` and `messages:`.

```ruby
client = Anthropic::Client.new

response = client.messages.create(
  model: Anthropic::Model::CLAUDE_OPUS_5_6,
  max_tokens: 1024,
  messages: [{ role: "user", content: "Extract the title: I just finished Dune." }],
  output_config: {
    format: {
      type: "json_schema",
      schema: {
        type: "object",
        properties: { title: { type: "string" } },
        required: ["title"],
        additionalProperties: false
      }
    }
  }
)
```

The `format` hash holds two keys: `type`, set to `"json_schema"`, and `schema`, which carries your raw JSON schema.